**Q: Since Cowork reads files straight off my laptop, everything is processed locally, right?**

No. When you start a Cowork task from the Claude Desktop app, Claude reaches your local files through that app, but the files it uses are processed on Anthropic's servers. What the desktop app gives you is direct access: you don't have to copy and paste a spreadsheet or a contract template into the conversation for Claude to use it. That access has a condition, too. Claude reaches the files through Claude Desktop while the app is open, so leave it running during a task that depends on your local documents.